Suppose someone in a Claude Enterprise organization needs to handle billing but shouldn't become an Owner. A custom role can hand over just that administrative area, and the same approach works for other areas like privacy. The member's role has to be "Custom" for this to work, since people who are Users, Admins, Owners, or Primary Owners retain whatever their built-in role grants and are unaffected. These area-by-area grants are called admin permissions, and they are configured in the role editor under the Permissions tab.